Months after launching an app for tracking equipment loans, a school's IT technician needs to see which records it holds, add a field for return condition, and keep refining it. He built the app on Base44, does much of his daily work in Claude, and would prefer not to move between the two for each change.

The Base44 connector's listing in the claude.com marketplace covers work on apps that already exist as well as new ones. It says users can query their app's data, update entity schemas and iterate on existing projects "without ever leaving Claude." An entity schema is the definition of a type of record in the app, so his new field falls under updating schemas. Looking through the loan records falls under querying data, and his later refinements fall under iterating on the project.